Friday's change ticket at a ski resort booking company has one line: connect the team's own encryption key to the Claude Platform workspace behind the reservations assistant. The engineer who owns the ticket wants to know whether anything could block it.

Two things could. A key like this is a customer-managed encryption key (CMEK), and both of these should be in place before it is attached:

1. The Compliance API is turned on for the organization.
2. Anthropic has approved the organization for Access Transparency, the feature that records human views of covered content by Anthropic personnel and delivers those records through the Compliance API Activity Feed.

Without both, Anthropic can refuse to attach the key. Having only one of the two leaves that risk open, so the ticket needs two earlier steps: turn on the Compliance API, and check the approval.